A volunteer at a food-bank charity inherited a script that writes donor thank-you letters with the Claude API. Its key lives in an environment variable with no label. The charity has several workspaces with different limits, and the script keeps being throttled. Her plan was to run it repeatedly and watch which workspace's usage moved.

One call settles the question. The `anthropic-workspace-id` response header carries the ID of the workspace that the API key or access token resolved to, which is the workspace the request counted against. She can print that header from the script's next response and match the ID to a workspace.

It pairs well with the `anthropic-ratelimit-tokens-*` headers, which show the most restrictive limit currently in effect. When those headers reflect an exceeded workspace per-minute token limit, `anthropic-workspace-id` identifies whose limit it is.